A student building a trivia bot wants Claude to look things up online. He guesses that a newer release of the lookup tool must have a newer name, so he drafts a definition that puts a date into the `name` field.

The date belongs in `type`. The web search tool in the beta Messages API (POST `/v1/messages`) comes in three versions, `web_search_20250305`, `web_search_20260209` and `web_search_20260318`, and each one uses `name: "web_search"`. The name is how the model calls the tool, and it stays fixed while the `type` picks the version.

To move his bot from the 20250305 version to the 20260318 version, he edits only the `type` string:

```json
{"type": "web_search_20260318", "name": "web_search"}
```

Among the three versions, `web_search_20260318` is the only one that has the `response_inclusion` field.